Priya runs IT for a logistics firm and has just given Claude access to the company's document tool through Claude Tag, which lets Claude act in connected tools from Slack channels. She wants Claude to see only the shipping team's material, so she searches the connector's settings for a folder picker and finds none.

No such control exists. A Claude Tag connector, which is Claude's own credential for a tool, has no setting for which pages, folders, or projects Claude can reach inside that tool. Its reach equals whatever the connected account can open there. If the account can read every team's folders, Claude can read them too.

Priya's fix happens in the document tool. She narrows what the connected account has access to, leaving it only the shipping team's content, and Claude's reach through the connector shrinks to match.